A platform engineer at a telecom software vendor is rolling out Claude Code to the whole engineering department through Claude Enterprise. The company already has a no-storage agreement for its Claude API calls, and she expects the rollout to inherit it.

Claude Code on Claude Enterprise is not covered by that agreement, which is called legacy zero data retention (Legacy ZDR). Legacy ZDR reaches Claude Code when it runs with API keys from a Commercial organization, meaning one under Anthropic's Commercial Terms of Service. Claude Code on Claude Enterprise instead has its own ZDR offering, separate from Legacy ZDR.

Two conditions apply to that offering: it is available only to qualified accounts on Claude Enterprise, and Anthropic must enable it separately. The engineer should ask Anthropic whether the account qualifies and get it enabled. The details, for Claude Enterprise organizations only, are at https://code.claude.com/docs/en/zero-data-retention.